A serialized-fiction writing partner condenses early chapters into a synopsis once the chat grows long. One colleague remembers that the latest exchanges are kept word for word after the synopsis, and another believes the synopsis replaces everything. They need to settle it before fixing the app for Claude Fable 5.2.

That model has preserved thinking, so the Claude API requires earlier messages to match what each `thinking` block's `signature` recorded, and a client-side summary rewrites those messages. In the preserved thinking migration workflow (`/claude-api preserved-thinking-migration`), whether any turns are replayed verbatim after the summary decides which fix recipe applies. The team therefore reads the summarizing code and records the answer first. A summary that the product relies on is a deliberate edit, which is replaced by its append-only form or, where none exists yet, measured and decided.